Member status in the Model Context Protocol (MCP) project has four requirements. The candidate needs several contributions to MCP, at least one of which is a merged pull request or an accepted contribution. Engagement must be ongoing over a minimum of 2-3 months, since one-off contributions do not qualify. Two-factor authentication must be enabled on the candidate's GitHub account. Finally, no existing Member may object within 7 days of the nomination.